A workplace-tools manager at a publisher wants a spreadsheet with one column per Claude option for each Slack workspace, filled in from the reply she gets whenever her script saves a change.

Her script calls Update Slack Workspace, the beta Claude API endpoint for Claude Tag settings (`POST /v1/organizations/claude_tag/slack_workspaces/{id}`). In its example response, the `settings` object holds six entries:

```json
"settings": {
  "enabled": true,
  "environment_id": "environment_id",
  "guest_policy": {"type": "allow"},
  "instructions": "instructions",
  "model": "model",
  "reply_mode": {"type": "automatic"}
}
```

That suggests six columns. Four of them take a plain value, while `guest_policy` and `reply_mode` are shown as objects with a `type` field, set to `"allow"` and `"automatic"` in the example. For those two columns she reads the nested `type`.